Giving Claude access to the live web, so that it can fetch a page, run a search, scrape content or crawl a site, is the job of a plugin found in the Claude marketplace. That plugin also covers work with structured data agents, meaning extraction agents that return structured data from websites. It is named Nimble, and the marketplace presents it as the "Nimble web data toolkit."